# How to clean up the MCP quickstart and pick what to build afterward

The "Build your first MCP server for Claude" quickstart leaves two things behind: a Node.js process serving the `roll_dice` tool in one terminal, and an entry named `quickstart` in the configuration of Claude Code, Anthropic's command-line coding tool. An MCP server is a program that gives Claude tools to call, shown to Claude users as a connector.

## Remove what the quickstart set up

1. Go to the terminal where `node server.mjs` is running and press `Ctrl+C` to stop the server.
2. Make sure your shell is in the `mcp-quickstart` folder. By default, `claude mcp add` saved the entry for that project folder.
3. Delete the entry:

```bash
claude mcp remove quickstart
```

Claude Code replies with this confirmation:

```text
Removed MCP server "quickstart" from local config
```

## Continue from the same code

**Show results visually.** The quickstart's `roll_dice` returns a line of text such as `Rolled 3d20: [16, 10, 20] total=46`. An MCP server can also have an interactive UI, and a small one for `roll_dice` can display the dice inside the conversation.

**Move to a real server.** Before replacing dice with your product's tools, find out what Claude's client supports and plan around it. Authentication, limits on result size, and timeouts all belong in that plan.

**Package it with guidance.** A plugin can hold your connector together with a skill that teaches Claude when to use it. The connector and the skill can both be submitted to the directory.